**Reply to a network engineer's ticket: "Which ports do we open for Claude?"**

Thanks for picking this up. If we use an MCP tunnel, you have no inbound ports to open. Here is the background.

The product team wants Claude to search our internal knowledge base. The search runs through a Model Context Protocol (MCP) server, and because that server is private, Claude has no way to reach it today. An MCP tunnel is Anthropic's feature for this gap: it provides Claude with a path to an MCP server that lives inside a private network. Tunnels are available in Claude Enterprise, and on Claude Platform they are in research preview.

Your ticket asked what the firewall change would look like. With a tunnel, the connections originate within our own network, which is why the firewall needs no inbound rules.

You also asked whether a tunnel is the right tool or just an extra component. Tunnels are meant for two circumstances:

1. Claude has to use an MCP server that can't be given a public endpoint.
2. Inbound traffic from Anthropic's IP addresses can't be permitted.

Your note says the knowledge base server can't be exposed publicly, which puts it in the first category. It also says the team won't accept inbound traffic from outside addresses, which is the second.

The product team's request named one more server, the one behind our public status site. Please leave it out of the tunnel plan. It can already be reached from the internet, and Claude should connect directly to an MCP server in that position.